**Turning off agents and limiting built-in tools in Claude Code**

There are two places to disable a particular agent in Claude Code: the permissions in settings.json and the `--disallowedTools` CLI flag. Either one takes the form `Task(AgentName)`. Limiting the built-in tools available to Claude during an interactive session is done differently, with the `--tools` flag. Version 2.1.0 introduced the agent syntax and brought `--tools` to interactive mode.